A background session in Claude Code is a full conversation that keeps running without a terminal attached, and it can move into a git worktree to isolate its work. Version 2.1.207 fixed what happens when such a session's process is restarted from agent view, the research-preview screen opened with `claude agents`. From that release, a session that had moved into a worktree kept its conversation through the restart.